Claude Opus 5.5, Claude Opus 5, Claude Sonnet 5.5 and Claude Haiku 5.5 are served on Amazon Bedrock's `bedrock-mantle` endpoint, but they aren't among the models listed as open to all customers. Their IDs are `anthropic.claude-opus-5-5`, `anthropic.claude-opus-5`, `anthropic.claude-sonnet-5-5` and `anthropic.claude-haiku-5-5`. Amazon Bedrock decides access criteria for each model individually, and the criteria for these four appear under Amazon Bedrock model access in the AWS console.